"Lesson sequence" is the part of a `k12-lesson-plan-creation` social studies plan that lays out phases in teaching order, with minutes summing exactly to the period. Anthropic's skill runs it from background knowledge to source work, discussion and exit ticket. The background phase carries its content inline as short labeled chunks the teacher actually says, a half page at most. Source work uses 2–3 guided analysis questions, scaffolded from observe, to source or contextualize, to corroborate and connect to the lesson's supporting question.